A Compliance Access Key carrying the relevant scope is the credential that most Compliance API endpoints require. There are three exceptions: the Activity Feed accepts any key with `read:compliance_activities`, the Safety Case endpoints accept some Compliance Access Keys and Console Admin API keys, and reading a flagged message takes an access token. Everything else needs the scoped Compliance Access Key, which leaves the directory endpoints and content endpoints out of reach for an Admin API key.